**How Claude's weekly limits reset**

Weekly limits on paid Claude plans reset at a fixed time each week, and that time is assigned to your account. The reset day and time don't move based on when you start using Claude or when your subscription begins. Each cycle gives you your full weekly allowance. Your next reset time appears in Settings > Usage.